**Questions and answers on desk booking with Robin (Workplace)**

*What is Robin (Workplace)?*
It is the Claude marketplace listing for Robin, the workplace platform that teams use to manage desks, rooms and hybrid office schedules and to optimize how their workplace is planned and used. The integration links Claude to an organization's workplace, and users then book desks and plan office use in plain language.

*How specific can a desk search be?*
Claude can look for a free desk on any floor, for a whole day or for a time window. The user may narrow the search by amenities.

*What happens when a chosen desk can't be booked?*
Claude can check whether specific desks are bookable, and it supplies the policy reason when one is not.

*Can users see their own habits?*
Yes. Along with upcoming bookings, Claude can show patterns such as a user's usual desk and the days that person is normally in.

*What office information is available?*
Office locations, floors, building hours and closed days can all be looked up. People, desks and spaces can be found by name.

*What are the tools called?*
Each name carries the prefix `graphql-mcp-server-`. The desk-booking tools include `graphql-mcp-server-book-desk`, `graphql-mcp-server-find-available-desks`, `graphql-mcp-server-end-or-cancel-desk-reservation` and `graphql-mcp-server-check-desk-availability`.